The Claude Security plugin's CI guide for GitHub Actions gives rules about base branches and skipped jobs, so that the required check does not turn green on a commit whose scan failed. After a change of base branch, do not re-run an older run. After a force-push of the base branch, or a change of base made with `GITHUB_TOKEN`, push a commit. Do not skip the job for external branches, meaning branches in another repository such as a fork, because a skipped job counts as passing.